**`sandbox.network.allowLocalBinding` in Claude Code on macOS**

`sandbox.network.allowLocalBinding` is the Claude Code sandbox setting that Claude began recommending for one particular failure in version 2.1.281, released September 23, 2026. The failure was a local dev server that could not bind a port. When that happened on macOS, the improved sandbox guidance had Claude point the user to this setting. The release notes listed the change for macOS only.

```text
sandbox.network.allowLocalBinding
```